**Q: Git no longer knows about a worktree that one of my Claude Code background sessions used. I delete the row and it pops back with no explanation. Am I stuck with it?**

That was the behavior before Claude Code v2.1.211, when every such delete was refused and the row silently reappeared in agent view, the research-preview `claude agents` screen.

In v2.1.211, deleting a session whose worktree git no longer recognized succeeded. Claude Code left the worktree directory on disk and named its path, so the files remained. When a delete was still refused, the session's row showed the reason, including the underlying git error if the worktree couldn't be removed.